A report of a broken link in a Claude cookbook counts as a Bug Report, as does broken code or incorrect information. A pitch for new content or a significant addition is a Cookbook Proposal, and a post about usage, API behavior or clarification is a Question. An external project or resource falls under Community Resource; gibberish, test posts, off-topic content and malicious intent fall under Spam/Noise; something already filed or addressed is a Duplicate. These six types come from the review-issue command (`.claude/commands/review-issue.md`) in anthropics/claude-cookbooks.